Repeating a block on a directory connector affects its timestamp differently depending on where it happens. An owner of a Claude Enterprise organization who again declines the connector with a block in claude.ai moves the time, while setting an already present block through the beta Connectors API changes nothing about it. That last-set time is the Connector Request Block's `created_at` field, written in RFC 3339 format.